Three layers of binaries connect a C# desktop app to Zoom's native Video SDK on Windows in the partner-built Zoom plugin's SDK wrappers guide. At the top is the managed C# application. At the bottom are `videosdk.dll` and its native dependencies, which are loaded dynamically at runtime. The piece between them, which the app references and which does the loading, is the C++/CLI mixed-mode assembly `ZoomVideoSDK.Wrapper.dll`.